**When grading Claude's legal summaries, aren't "factual correctness" and "legal precision" the same thing under two names?**

They are separate success criteria for legal summarization with Claude, and they check different things. Factual correctness asks whether the summary accurately represents what is in the document: its facts, its legal concepts, and its key points. Legal precision looks at terminology and at references to statutes, case law, or regulations, which must be correct and aligned with legal standards.

As an illustration, a sublease summary that states the wrong monthly rent fails on factual correctness. One that gets the rent right but misidentifies a statute fails on legal precision.